What does a C# developer hand to `client.Messages.CreateStreaming` to start a stream on the Claude API? One object that names the model, sets the token maximum and lists the user's message. A request for a haiku, for example, can use `claude-opus-5-6`, a `MaxTokens` value of 64000 and one `UserMessageParam`. The C# SDK type that carries all of this is `MessageCreateParams`.

```csharp
var parameters = new MessageCreateParams { Model = "claude-opus-5-6", MaxTokens = 64000, Messages = [new UserMessageParam { Content = "Write a haiku" }] };

await foreach (RawMessageStreamEvent streamEvent in client.Messages.CreateStreaming(parameters))
{
    // read each event
}
```